**Project versus project tag with a parent key: same rules?**

*I maintain reporting for a parent organization and treat these two dimensions as interchangeable. Is that safe?*

It isn't, because they fail under different conditions. In the Usage and Cost Analytics API's beta reports (beta header `analytics-usage-cost-2026-08-24`), a parent organization's key behaves like this:

- **By project tag:** grouping or filtering returns a `400` error. Send the request with each child organization's Analytics API key instead.
- **By project:** grouping or filtering returns a `400` error when an organization that the request reads doesn't have access to project tags.

So the project tag failure follows from the key alone, while the project failure depends on which organizations the request reads and whether they have access to project tags.